**A local tool vanishes on machines that missed the update**

Marcus deployed an inventory tool, a local (`stdio`) server, to a retail chain's Claude Desktop on 3P (third-party) fleet. He put every path in `platformOverrides`, the per-operating-system replacements of a `managedMcpServers` entry, and gave the entry no `command` of its own. The tool disappeared on back-office PCs running an older version.

Older versions ignore `platformOverrides` and use the entry's values. They, and some later versions, also drop a local entry that has no `command` of its own. Until all devices are updated, the Windows values belong in the entry itself, so Marcus restructures it:

```json
{
  "name": "inventory",
  "transport": "stdio",
  "command": "C:\\retail\\inventory.exe",
  "platformOverrides": {
    "darwin": { "command": "/opt/retail/inventory" }
  }
}
```

The entry now has its own `command` for the PCs, and Macs on versions that know `platformOverrides` use the `darwin` path.